A researcher hunting for flaws in open-source libraries wants to show that a suspected bug fires when a real program uses the library, and reading the code alone can't demonstrate that.

Anthropic's guide "Using LLMs to secure source code" describes how one team scanning open-source packages handled this. The team built a verification step, meaning a check that a finding is actually exploitable, in three stages. It scanned the package, generated a proof of concept (PoC), and then deployed a mock application that uses the package and triggers the PoC. The guide says this step helped to close the loop.

The team summed up its own view in one sentence: "Validation is the biggest holdup and the PoC is the validation."